**Worktree creation in Claude Code died with `Git was not run: the repository's own git config sets <key>`, where the key was `lfs.standalonetransferagent`. Safe to ignore?**

You have to deal with it before retrying. The key in that message points Git LFS at a program to run. `lfs.standalonetransferagent` is one such key, and `lfs.customtransfer.<name>.path` is another. What to do depends on whether you recognize the setting. If you added it, move it to your global git config. If it's unfamiliar, delete it from the repository's git config, because a tool or checkout you don't trust may have written it. In both cases, retry once the repository's config no longer contains the key.